**Q: Right now my browser test just sleeps a few seconds and hopes the MCP App widget has loaded in the MCP Inspector. Is there something better to wait on?**

Poll an attribute instead of sleeping. The MCP Inspector's Apps screen, used for MCP Apps (tools that carry a UI widget), exposes a stable automation contract. Select `[data-testid="apps-form"]` and read its `data-app-status` attribute. The value starts at `idle`, moves to `loading`, and then becomes either `ready` or `error`.

Have your test keep polling until it sees one of those last two values. On `error`, read the `data-app-error` attribute, which carries the reason.